**Q: I want only the spend limit increase requests that were turned down. Should I pass `status=rejected` to the Claude API? And if I pass nothing, do I just get the open ones?**

Both guesses need correcting. On `GET /v1/organizations/spend_limit_increase_requests`, the filter is called `status[]`. It is optional and takes an array of `SpendLimitIncreaseRequestStatus` values, of which there are three: `"approved"`, `"denied"` and `"pending"`. The value for turned-down requests is `denied`.

```bash
curl -G https://api.anthropic.com/v1/organizations/spend_limit_increase_requests \
    --data-urlencode 'status[]=denied' \
    -H 'anthropic-version: 2026-10-21' \
    -H "Authorization: Bearer $ANTHROPIC_API_KEY"
```

Leaving `status[]` off returns requests in every status, not just pending ones. To get only the undecided requests, send `status[]=pending` explicitly.